Message Batches API timing on the Claude API involves three figures: 1 hour, 24 hours and 29 days. Most batches, meaning groups of Messages API requests processed asynchronously, complete within the first of these. The second is the maximum processing time. The third is how long results stay available, and it is measured from when the batch was created rather than from when it completed.